Create External Key (beta) on Google Cloud (Anthropic managed) is called with a POST to `claude.googleapis.com`, and it creates an external key config owned by the caller's organization. The URL names the Google Cloud project through `$ANTHROPIC_GOOGLE_CLOUD_PROJECT`, uses the location `global`, continues with `claudeOrganization/invoke`, and ends with the ordinary Claude API path `/v1/organizations/external_keys`.

```
POST https://claude.googleapis.com/v1/projects/$ANTHROPIC_GOOGLE_CLOUD_PROJECT/locations/global/claudeOrganization/invoke/v1/organizations/external_keys
```